**Planning with Sonnet, executing with Haiku 4.5: SonnetPlan in Claude Code 2.0.17**

When Claude Code 2.0.17 shipped on October 15, 2025, choosing the newly listed Haiku 4.5 split the work between two models by default. Sonnet handled plan mode and Haiku handled execution, a pairing known as SonnetPlan. Anyone running Claude Code through Bedrock or Vertex did not receive the upgrade automatically in that release. For them, the route to upgrading was to set this variable by hand:

```
ANTHROPIC_DEFAULT_HAIKU_MODEL
```